**How to build a multi-step Claude workflow with short, guided replies**

These steps combine three techniques described in reference answers from the Claude Cookbook retrieval augmented generation guide, published July 2, 2024. The answers describe the Claude Messages API as documented at that time and do not single out a model version. The running example sorts a customer question into a category and then drafts a reply.

**Step 1: chain the prompts.** Break the job into subtasks, here classification followed by drafting, and give each subtask a separate prompt. Chaining improves accuracy and consistency because Claude's whole attention goes to one manageable piece at a time, which leads to fewer errors than attempting the full job in one request.

**Step 2: guide the classification reply.** Pre-filling means writing the beginning of Claude's response yourself. Place that partial response in the last position of the messages list, and it shapes what Claude produces.

**Step 3: cap the length.** When the classification step needs only a very brief output, limit it with the `max_tokens` parameter. A value of 1 is the example given for an extremely short response.

**Step 4: stream the drafting step with care.** If the longer reply is streamed, design the consumer for the Messages format. A Messages stream may contain more than one content block, with blocks of varying types, so it is more complex to process than a Text Completions stream. For plain text, another reference answer in the guide describes calling `client.messages.stream()` and iterating over `stream.text_stream`.